Usage credits, once enabled on a paid Claude plan (Pro, Max, or Ultra), take effect when any one of the plan's included limits is fully used. That can be a five-hour session limit, the weekly limit, or, on Max and Ultra, the weekly limit for Fable. Requests then switch to pay-as-you-go pricing and keep working. Two conditions end this continued use: reaching the monthly spend limit, or running out of credit balance while auto-reload, the automatic purchase of more credits, is off.